**Running results and late results: text that the API adds**

A running result is a `tool_result` with `status: "running"` that answers a slow custom tool call early. A late result is a further `tool_result` for the same call, sent afterward. On models that support async tools, the Claude API attaches short text of its own to both kinds. That text is counted as input tokens, and for a late result it comes to one or two tokens per line of tool output. Application code neither produces this text nor reads it.